A team forecasting prompt cache hits for a Claude API service that adjusts reasoning from request to request should count on losing the whole cache at each adjustment. Claude's prompt includes the thinking settings and the effort level along with the visible content, which is why identical text does not guarantee a hit. Three changes call for this full-invalidation assumption: a different `thinking.type`, a different `budget_tokens`, and a different top-level effort.